**Finding cost rows with no inference region**

Some rows in the Claude API's legacy Get Cost Over Time report (Claude Enterprise organizations, `read:analytics` key) can have no inference region set. Those rows are selected with the value `not_available`, which sits alongside the region values `us` and `global`. Grouping with `group_by[]=inference_geo` gives a separate figure for each region, while filtering on any of the three values is done with the `inference_geos[]` query parameter.

```
GET /v1/organizations/analytics/cost_report?starting_at=2026-03-01T00:00:00Z&inference_geos[]=not_available
```